AI adoption sticks where the payoff is obvious, and the payoff is obvious when a team begins with a real problem. Usually that problem is the repetitive one consuming the team's day. This observation about Miro's teams comes from Kate Hostetler, a Senior Product Marketing Manager at the company, who named it as the thing teams get right during an Anthropic interview about Claude Cowork. She set it against two mistakes: overbuilding and never customizing.